Limits on linked cloud accounts, the cloud accounts that organizations prove they administer so that Anthropic programs can apply to their Claude usage, come in two forms. An account can be linked to one organization at a time. Each cloud also allows 10 linked accounts by default, and organizations that are linked together in the Verification Portal share that number. After the limit is used up, the portal says "Account limit reached".